A systems security engineer has been told to evaluate a new AI desktop deployment and recommend how to set it up safely. She would like written guidance from the vendor that she can read right away.

With the July 7, 2026 launch of Claude Code and Claude Cowork in Claude for Government Desktop, Anthropic said it was publishing its FedRAMP Secure Configuration Guide for security teams evaluating the desktop deployment. The guide is a public-facing document that customers can use to configure their Claude for Government product in a secure manner. Its public status sets it apart from two other documents Anthropic described at the same launch, the formal change notification and the penetration-test summary, which are available under NDA through Anthropic's trust center. For setup guidance, the Secure Configuration Guide is the document that fits her task.